**Claude Code behaves as if a key was never set**

Three explanations cover a setting that Claude Code ignores. The file may be broken, with invalid JSON or a value that was rejected. The value may not be allowed from that file, as with `permissions.defaultMode` set to `auto` in project settings. Or a competing definition wins: managed settings, the `--settings` flag, a higher-ranked file, another flag, an environment variable, or a stricter value on a security key. Begin the diagnosis by listing the loaded files with `/status`.